Climbers name new routes however they like, so a crag-guide app is packed with coinages such as "Crimpzilla" and "Slabracadabra." Its developer assumes Claude keeps a fixed dictionary and considers replacing unfamiliar names with placeholders before sending text.

Claude does not require every input to be a known whole word. It encodes text into tokens, units that can correspond to words, subwords, characters, or even bytes in the case of Unicode. Smaller tokens allow a model to handle uncommon or never-before-seen words. Larger tokens improve data efficiency during both pretraining and inference, and they are used when possible.

The developer can send route names as written. Since the characters per token depend on the model and the language, token counting with the intended Claude model shows exactly how many tokens a name-heavy guide entry takes.